**Q: How do I get Claude Code's named subagents to stop launching as teammates? I'd rather not restart, since I'm deep into this session.**

Turn off agent teams, the experimental feature that makes a subagent named in the lead's session launch as a teammate. Set `CLAUDE_CODE_EXPERIMENTAL_AGENT_TEAMS` to `0` in `settings.json`:

```json
{
  "env": {
    "CLAUDE_CODE_EXPERIMENTAL_AGENT_TEAMS": "0"
  }
}
```

No new session is needed. Claude Code reapplies settings-file `env` values to the running session when you save, and it rereads the variable each time Claude spawns a subagent. The next subagent Claude names therefore launches as a subagent. If you put this in user settings, a value of `1` in project settings, local settings, a `--settings` payload, or managed settings can still keep agent teams enabled.